**An EFS event says who, not what**

Searching a `user_profile.program_status_updated` payload for `active` or `rejected` finds nothing, because this Claude Platform webhook event omits the Enterprise Frontier Safeguards (EFS) status. The top level has `type` (set to `"event"`), an `id` like `whe_...`, and `created_at`. The `data` object has `type`, `user_profile_id`, `id`, and `organization_id`. The status itself is in `programs.efs` on the profile returned by `GET /v1/user_profiles/{id}`, and the `uprof_...` value to put in that path is `data.user_profile_id`.